**I'm close to my usage limit. Will checking my Claude recap eat into it?**

Viewing it won't. Opening Claude's monthly recap, the summary of your activity under Reflect in Settings, doesn't count toward your plan's usage limits. The exception comes when you act on something there: if you start a conversation from a suggestion on the recap page, that conversation counts toward your usage like any other chat. You can read the stats, topic breakdown and suggestions without using your allowance, and save any suggested conversation for later. The recap is available on Free, Pro, Max and Ultra plans with memory on.